A grocery delivery company is swapping the self-supplied certificate authority (CA) on its Helm-installed Claude Enterprise MCP tunnel. The `openssl verify` check against the new `ca.crt` printed `OK`, and the engineer is ready to test right away.

The proxy needs a restart first, in every cluster, once the check there passes:

```bash
kubectl -n mcp-tunnel rollout restart deployment/mcp-tunnel &&
  kubectl -n mcp-tunnel rollout status deployment/mcp-tunnel
```

Two conditions end the wait: the rollout has finished, and this listing shows no old pod:

```bash
kubectl -n mcp-tunnel get pods -l app.kubernetes.io/component=gateway
```

The tool-call test follows when each install serves the new certificate, and the old CA is revoked only after that test passes. Replace `mcp-tunnel` with the install's name if it differs.